Timing decides what a change of model or effort level costs in Claude Code. Making the change as a session opens or immediately after running `/clear` is inexpensive, while making it deep into a long conversation is costly, since the cached history stops applying and must be processed again. The point is to pick the moment, not to give up switching: "None of this means you should never switch models or effort," writes Lydia Hallie in her article "Maximizing the value of your Claude Code sessions."